Partway through a long asynchronous job, an agent built on Claude Fable 5 may have something that the user needs word for word: finished code, a message draft, exact progress figures, or the answer to a question posed while the loop was running. Delivering it should not require ending the turn. The mechanism for this is a send-to-user tool, which the developer defines under the name `send_to_user`.